The design-question instruction, found in Anthropic's Haiku coding block and Opus checkpoint block for the Claude API's beta advisor tool, covers design, architecture, and risk questions where no file is touched. If the executor model's reply would be analysis or a recommendation with no other tool calls, it calls the stronger advisor model first, because such a judgment call is exactly where a second opinion is highest-value. The Opus text alone adds: "(This does not apply to simple factual lookups or arithmetic; those you answer directly.)" The block for Claude Haiku 4.5 has no such sentence.